**Doing Postman work from an agent**

A developer may want an agent to set up Postman in a repository for the first time, or to mock an API that has not been implemented yet. The same developer might also need collection and governance checks running in CI, a monitor on a live endpoint, help deploying and debugging Postman Flows, or generated API documentation published. All of these jobs appear in the description of one entry in the Claude plugin marketplace on claude.com, the plugin named Postman.